Floor registration comes before round 1 of an eval-driven Claude cost-reduction search. The team fixes the quality floor, the eval score that a cheaper model and effort configuration must reach, and states the rationale. The baseline's best repeat is one example of a valid choice; the baseline mean read after the fact is never valid. One measured migration registered its floor above the baseline mean, since a one-repeat score at or just under that mean is as likely below baseline as at it.